**File expiry in the Claude Files API**

A file uploaded to the Claude Files API can be given a limited lifetime. In the Anthropic PHP SDK the setting is `expiresInSeconds`, a named argument of `$client->files->upload()`. It takes a whole number of seconds, and the clock starts at the moment of upload. The smallest accepted value is 3,600, which is one hour. The largest is 7,776,000, which is 90 days.

The value is fixed once the file is uploaded, and there is no later chance to lengthen or shorten it. That permanence matters because of what follows expiry: a message that refers to an expired file fails. An application should therefore choose a lifetime long enough to cover the last request that will use the file.

```php
use Anthropic\Core\FileParam;

$temporary = $client->files->upload(
    file: FileParam::fromString($content, 'report.txt', contentType: 'text/plain'),
    expiresInSeconds: 86400,
);
echo $temporary->expiresAt?->format(DATE_ATOM), "\n";
```

Here 86,400 seconds gives the file one day. The returned object reports the deadline in `expiresAt`, which the last line prints in `DATE_ATOM` format. The upload uses `$client->files` without a beta header, as PHP SDK 0.43.0 and later allow.

Expiry has one limit in meaning: it is not a guaranteed-deletion control. A developer should not infer from a passed `expiresAt` that deletion is assured, and should read Anthropic's File expiration guidance for the Files API before depending on expiry for data handling.